An engineering lead is told that a chunk of her team's code is exposed by default, and she wants to check the claim herself before assigning work. In the Claude Security plugin for Claude Code, Stage 1 (Default Attack Surface Reduction) of the attack-surface-analysis skill is set up to allow that check.

For each candidate, which is code reachable in the default configuration but unused by any default functionality, the stage has Claude record five things: the entry point, the authentication required, the interaction required, the code path, and the lines of code (LoC) that become reachable. These records are kept under `findings/`, each named for the candidate's id. The purpose is that every claim can be checked against a trace, so the lead can take an id, open the matching record and follow the path through the code.